CITE-seq is a data type that combines two measurements. The first is scRNA-seq, which gives the transcriptome. The second is a set of protein surface markers, measured as antibody-derived tags, abbreviated ADT. This is how CITE-seq is described in `citeseq_totalvi.md`, the totalVI reference in the scvi-tools skill of Anthropic's Bio-Research plugin, which treats the RNA and the protein as two modalities of one dataset.